# Troubleshooting: sign-in problems in Claude Duet for Mac

Claude Duet for Mac accepts three sign-in methods: Google, an email address, and an organization's single sign-on. Find the symptom that matches yours.

**There is no Sign in with Apple option.** The Mac app doesn't offer it. If you created your account with Apple, look up the email address shown in your Claude account settings and sign in with that address.

**Google blocks my work account.** Switch to email sign-in.

**I clicked "Sign in" in the email, but the app is still waiting.** The click opens a page that displays a six-digit code. Type those six digits into Claude Duet to finish.

**macOS asks to share my age range.** This request can appear before sign-in. Users must be 18 or older.

**My Mac uses Reduced Security on macOS 27 and I can't sign in.** Use Claude Duet on the web at claude.ai/duet.

**Single sign-on starts but doesn't finish.** When an organization requires a specific browser for single sign-on, sign-in may not complete in the app. For now, use claude.ai/duet.

**The app sent me to claude.ai when I tried to buy something.** That is expected. Plans and usage credits are bought on the web, not in the Mac app, so the app opens claude.ai for the purchase.